**My root `SKILL.md` declares `commands` and has a 700-character description. Will its `name` rename my plugin, and what happens to all that text?**

Because the frontmatter declares plugin components, the Claude Enterprise Plugins API merges several of its values into the manifest on upload:

- `name` becomes the manifest's `displayName`, cut to its first 64 characters. It does not replace the `name` that `plugin.json` must declare.
- `description` is merged and cut to its first 500 characters, so your last 200 are dropped from the manifest.
- `version` and `license` are merged too.

Anything already set in `plugin.json` keeps its value. To control the wording, write your own `description` there, at most 500 characters long.